Before a long afternoon of meetings, Tomasz wants Claude to research which major project his team should tackle next. Two things hold him back: he doesn't know whether his code will be sent anywhere, and he doesn't know how long the research will take.

The `/big-bets` command in Claude Code, in public beta on some plans and unavailable in organizations with the HIPAA configuration, answers the first question before anything starts. When Tomasz enters it, a dialog opens and states whether the run uploads his repository. Once he confirms, a cloud session (a Claude Code session running on cloud infrastructure) starts in auto mode, so he needs access to auto mode. As for timing, most runs are done within an hour, which fits inside his meeting block.